Explain by Scrimba is a plugin listed in the Claude marketplace. With it, a user can ask their agent to explain anything, and the explanation arrives as an instant narrated slideshow. The listing names several kinds of subject the plugin can handle: a concept, a document, an architecture, a codebase, and a git branch or PR (pull request).